**Review of a draft plan for launching Claude**

> Draft: finish admin setup, send the CEO's kickoff email, enable Claude for all staff, let people explore, and decide on connectors and policies later.

**One step is not a rollout.** Enabling access and emailing staff confuses launch with enablement; the plan needs change management. A typical rollout has three phases (Pilot, Expansion, Scale and Monitor), paced to suit the organization. They presume the Claude Enterprise Administrator Guide's Setup and Configuration steps are complete.

**The draft misses all five principles** in Claude Academy's rollout playbook:

- Executive sponsorship must be visible and sustained, beyond a kickoff email.
- First experiences should be curated toward high-value use cases. "Let people explore" invites first-impression failure, since unguided experimentation underwhelms. Prepare starter use cases per role.
- Connectors, which give Claude access to existing tools, should be enabled early.
- A champion network comes first, so every team has an adopter who can demo, troubleshoot and evangelize. Champions should lead first sessions.
- Governance of connector approval, skill creation and access policies is defined from Day 1.

**Requested change: begin with a pilot** that validates the configuration and yields first proof points. Admins should recruit 1–2 champions in each pilot department and enable initial connectors org-wide, sequencing security review by risk tier (read-only first is common). They should set the pilot group's governance posture for sharing skills (task instructions for Claude) and plugins (bundles of skills and connectors), define 2–3 success metrics with feedback loops, and announce the launch to the pilot group. Champions then try Anthropic's pre-built function plugins for their department, build 2–3 starter skills for their own work, and report successes and blockers.